Costs can multiply unseen when the retry loop in a Claude app eval fires again immediately after each rate-limit response. The same zero-delay loop can also bring down a whole batch over one 429 that was only transient. A runner avoids both problems on 429 and overloaded errors by limiting the number of attempts and waiting a randomized interval before each retry, an approach called jittered backoff.